# Code Review: A Shell Script That Reports Who Created an API Key

A teammate submitted a script that calls the Claude Admin API's Retrieve API Key endpoint and pipes the JSON to `jq`:

```bash
curl https://api.anthropic.com/v1/organizations/api_keys/$API_KEY_ID \
    -H 'anthropic-version: 2026-10-21' \
    -H "Authorization: Bearer $ANTHROPIC_API_KEY" \
  | jq '.created_by.user_id'
```

**The request is correct.** The URL ends with the ID of the key to look up, and the credential is passed as a Bearer token. Please add a comment saying that `ANTHROPIC_API_KEY` must hold an Admin API key, because the endpoint requires one and the variable name does not show it.

**The version header can stay.** On this endpoint `anthropic-version` is an optional string header, and `2026-10-21` is the value that the example call uses.

**The `jq` filter mixes up two objects.** In the example response, the creator and the principal name their identifiers differently:

```json
{
  "created_by": { "id": "user_01WxYzAbCdEfGhJkMnPqRsTu", "type": "user" },
  "principal": { "type": "user_actor", "user_id": "user_01WxYzAbCdEfGhJkMnPqRsTu" }
}
```

The key's creator is found at `.created_by.id`, beside a `type` of `"user"`. The field `user_id` belongs to `principal`, whose `type` is `"user_actor"`. Since the script reports the creator, change the filter to `.created_by.id`.

**Consider printing identifying fields as well.** The endpoint returns a `BetaAPIKey` object. In the example 200 response its top-level `type` is `"api_key"` and its `id` starts with `apikey_`, so including them makes clear which key each line describes:

```bash
jq '{id, type, creator: .created_by.id}'
```